To tell Anthropic from Python that a Safety Case you investigated is a confirmed violation in the `cyber` category, build a client with your admin key and send one request naming the case:

```python
client = anthropic.Anthropic(api_key=os.environ["ANTHROPIC_ADMIN_KEY"])

case = client.beta.compliance.review.cases.respond(
    "rvc_01Hq3Zt8KpWv5NcR2yLbXs7D", determination="violation", policy_categories=["cyber"]
)
print(case.status.type)
```

The request closes the case and can't be changed afterward. The returned object is the Safety Case, so `case.status.type` shows its status. This is the `cases.respond` method of the Safety Cases API, which is in beta.